Preset CLI Skills is a plugin listed in the Claude marketplace. It supplies Preset CLI skills, where CLI stands for command-line interface, and those skills target three kinds of explicit work: shell workflows, scripting workflows and CI/CD (continuous integration and continuous delivery) workflows. All three are driven by a command-line tool called `sup`.